Priya consults for two companies, each with its own Anthropic organization. Her script for reading a company-wide webhook works for the first client. For the second it returns `404`, although the code and headers are identical.

Per-organization enablement can explain the difference. In the Claude API, organization webhook endpoints are webhook endpoints that belong to the organization instead of one of its workspaces, and Anthropic turns them on for each organization individually. Until that happens for an organization, its requests to `GET /v1/organizations/webhooks/{webhook_endpoint_id}` return `404`. The first client having access says nothing about the second.

Priya confirms that her script sends `anthropic-beta: webhooks-2026-10-07`, because a missing beta header produces the same status. With the header in place, the open question is whether Anthropic has enabled the beta for the second client. It is not available to organizations with HIPAA readiness enabled.